**Shared project memory (Claude Desktop on 3P, 20.10192.0 or later)**

Memory sharing between a project and the rest of a user's work is on by default in Claude Desktop on third-party (3P) version 20.10192.0 or later. Inside a project, Claude can read the user's memory from outside it. In chats and tasks outside the project, scheduled tasks included, Claude can read the project's memory. Both directions are read-only, so Claude doesn't change notes across the boundary. Two exceptions apply: in a project chat, and in a project's Chat conversations in Claude for Government, Claude reads the project's memory alone.